A developer at an architecture studio built a small materials-lookup service and left it on a plain address, `http://tools.example.com/mcp`. Designers who try to use it from Claude in PowerPoint see "Failed to fetch".

The studio deploys the Claude for M365 add-ins through Google Cloud Vertex AI, and the service is listed as a connector, meaning an MCP server that the admin configures for the add-in. The address is a likely cause. The add-in's own page uses `https`, so the browser blocks its requests to an `http` address, and the add-in gets no response.

The fix has two parts: serve the MCP endpoint over `https`, and list the `https` address in place of the old one. If the error remains, a blocked host or missing CORS headers can produce the same message, so the developer checks those too.